# What an omitted attribute means in the Anthropic Terraform provider

Leaving an attribute out of a configuration does not have one fixed meaning in the Anthropic Terraform provider. Settings added in version 0.2.0 (2026-12-15) show three different outcomes.

**The current value stays.** `async_tools` on `anthropic_beta_deployment` decides whether the agent can go on working and respond to messages while its tool calls run, which `{ enabled = {} }` allows. A new deployment starts at `{ disabled = {} }`. On an existing deployment, removing the attribute preserves whatever value it has, so switching async tools off takes an explicit line:

```hcl
async_tools = { disabled = {} }
```

**Terraform plans a default.** On `anthropic_beta_agent`, a custom tool written without a `permission_policy` receives `{ always_allow = {} }`. Terraform plans that value, sends it, saves it and displays it in the plan. If the tool's policy was set outside Terraform, the next plan shows it returning to `always_allow`, unless the policy is written in the configuration or listed under `ignore_changes`.

**The service supplies the value.** On `anthropic_beta_bedrock_agent`, an omitted `permission_policy` on a custom tool is filled in by the service. Editing or moving that tool discards a policy that was set outside Terraform, and the plan says no more than "(known after apply)".

Omission therefore preserves the value in the first case, produces a visible default in the second, and hands the choice to the service in the third.